# Worked example: starting `src/main.rs` for the Rust MCP weather server

This example builds the top of a Model Context Protocol (MCP) server that reads alerts from the National Weather Service (NWS) API. Run `cargo new weather` and then `cd weather`, which work the same on macOS, Linux and Windows. Dependencies belong in `Cargo.toml`. With `edition = "2024"` set and `rmcp`, the Rust MCP SDK, already listed, add the supporting crates:

```toml
tokio = { version = "1.53", features = ["full"] }
reqwest = { version = "0.13", features = ["json"] }
serde = { version = "1.0", features = ["derive"] }
serde_json = "1.0"
anyhow = "1.0"
```

Server code belongs in `src/main.rs`, with imports and constants first:

```rust
use anyhow::Result;
use rmcp::{
    ErrorData, ServerHandler, ServiceExt,
    handler::server::{router::tool::ToolRouter, tool::schema_for_output, wrapper::Parameters},
    model::*,
    schemars::{self, JsonSchema},
    tool, tool_handler, tool_router,
    transport::stdio,
};
use serde::Deserialize;
use serde::de::DeserializeOwned;
use serde::Serialize;

const NWS_API_BASE: &str = "https://api.weather.gov";
const USER_AGENT: &str = "weather-app/1.0";
```

`NWS_API_BASE` holds the address of the weather API, and `USER_AGENT` holds the string `weather-app/1.0`.

Next come structs that receive the API's JSON. Each one derives `Debug` and `Deserialize`:

```rust
#[derive(Debug, Deserialize)]
struct AlertProperties {
    event: Option<String>,
    #[serde(rename = "areaDesc")]
    area_desc: Option<String>,
    severity: Option<String>,
    description: Option<String>,
    instruction: Option<String>,
}
```

Only one field here needs an attribute. The NWS response names it `areaDesc` in camelCase, while the struct calls it `area_desc` in snake_case, and `#[serde(rename = "areaDesc")]` links the two. Single-word fields such as `event` and `severity` carry no rename. All five fields of this struct are `Option<String>`.